`external_key_id` is the only path parameter of the Claude API's Delete External Key endpoint, which deletes an external key config. The parameter is a string that holds the ID of the External Key, and its maximum length is 2048. It fills the last segment of the request path:

```
DELETE /v1/organizations/external_keys/{external_key_id}
```